**Q: Do analysts using CLUE Investigate at Anthropic still have to write the SQL themselves?**

No. CLUE Investigate, part of Anthropic's CLUE (Claude Looks Up Evidence) detection and response platform, lets security analysts query all security-critical logs in natural language. An analyst can ask, "What are all the failed logins for this system over the past day?" and Claude executes the necessary SQL queries. Jackie Bow, technical lead of the team that built it, says, "Claude is much better at writing precise queries than humans are."

The tool runs an agentic loop. An orchestrator issues commands to sub-agents, which execute queries in parallel, gather findings and synthesize the results into coherent investigation summaries.